A credential below the developer role can neither list nor download versions of the file that Anthropic publishes for checking customers' zero data retention (ZDR) eligibility. In the Python SDK, the calls concerned are `client.beta.user_profiles.eligibility_lists.list` and `client.beta.user_profiles.eligibility_lists.download` on the Claude API, under the `platform-efs-attestation-2026-11-05` beta. The missing role shows up as a 403 error on either call. A failure that you should simply retry shows up as a 503 error instead.